Six platforms besides Anthropic's own Claude API let Claude back its answers with exact text from supplied documents. Three belong to AWS: Amazon Bedrock, Amazon Bedrock (bedrock-runtime) and Claude Platform on AWS. Two are forms of Claude Models on Google Cloud, one Google managed and one Anthropic managed. Microsoft Foundry completes the group. On all of them the capability is the citations feature, delivered through the Messages API with every model supported.